**My plan is to copy the approval state straight from the Enterprise Frontier Safeguards webhook body into our database. Any reason not to?**

There's nothing to copy. A `user_profile.program_status_updated` event from Claude Platform doesn't contain the customer's Enterprise Frontier Safeguards (EFS) status. What it gives you is `data.user_profile_id`, which identifies the customer's user profile. Take that ID and retrieve the profile:

```
GET /v1/user_profiles/uprof_011CZkZCu8hGbp5mYRQgUmz9
```

The current status is in `programs.efs` on the response (`Programs.Efs` in C# and Go), so store what you read there. Treat the event as a prompt to look, since it says only that the status might have changed, and the retrieved value can match what you already had.